**Finding a skill or plugin and changing who gets it**

To change default or group access for a skill or plugin in a Claude Team or Enterprise organization, locate the item and click the menu button that ends its row. The same menu shows version history plus details and files, although files of user-created items are not visible. Locating it means searching by name or filtering on Type (skills or plugins), Audience, or Source (Your organization, Organization library, or one marketplace). For an organization-managed skill, pick Organization library. All of this happens on the Inventory tab in Organization settings > Plugins & skills.